**As agents get smarter, surely they need less oversight. What's the view from Balyasny?**

Charlie Flanagan, Chief AI Officer of Balyasny Asset Management, argued the opposite. In an interview Anthropic published on September 17, 2026, he said the direction of travel is toward more capable agents that can take longer-running, multi-step actions, and that this "makes governance more important, not less." At his firm the response was to build BAMAgent, an internal platform for securely deploying agents into approved workflows. He also gave advice to other companies: in his opinion, every enterprise should be developing a strategy to move toward a hosted-agent model, one that allows enterprise management and enforcement while maximizing the utility of agents for users.